To stop a single Claude Managed Agents session from spending more than $25.00, attach a hard cap when you create it. The cap is written in cents, so $25.00 becomes `"2500"`. This mechanism is the session budget, passed as `budget` on `POST /v1/sessions` in the `managed-agents-2026-04-01` beta. With cURL the request looks like this:

```bash
curl -X POST https://api.anthropic.com/v1/sessions \
  -H "Content-Type: application/json" \
  -H "x-api-key: $ANTHROPIC_API_KEY" \
  -H "anthropic-version: 2026-10-21" \
  -H "anthropic-beta: managed-agents-2026-04-01" \
  -d '{
    "agent": { "type": "agent", "id": "agent_abc123" },
    "environment_id": "env_abc123",
    "async_tools": { "type": "enabled" },
    "budget": {
      "type": "limit",
      "max_list_cost": { "amount": "2500", "currency": "USD" }
    }
  }'
```